The Amazon Bedrock endpoint that an application calls decides which backend class it uses in the Anthropic Java SDK. Requests to the `InvokeModel` API on `bedrock-runtime` call for `BedrockBackend.fromEnv()` or `BedrockBackend.builder()`. Requests to `bedrock-mantle` call for `BedrockMantleBackend.fromEnv()` or `BedrockMantleBackend.builder()`. The Gradle setup is the same in both cases, because one add-on, `anthropic-java-bedrock`, contains the two classes:

```kotlin
implementation("com.anthropic:anthropic-java:3.27.0")
implementation("com.anthropic:anthropic-java-bedrock:3.27.0")
```